# Briefing: What `/material-contract-schedule` Produces

**Where it lives.** Anthropic's claude-for-legal GitHub repository includes a Corporate Counsel plugin named corporate-legal. Its material-contract-schedule skill turns diligence findings into the material contracts disclosure schedule, following the purchase agreement's Material Contract definition and schedule format.

**How it is called.** The command is `/material-contract-schedule`, and its argument is a purchase agreement path or a pasted Material Contract definition. Phrases such as "material contracts list", "schedule 3.X", "disclosure schedule" and "build the contracts schedule" are also listed as occasions to use it.

**Data gathered per contract.** The skill says a schedule typically needs the counterparty name, contract title or type, date, term or expiration, and annual or total value, the last taken from the contract or management data. It also needs the materiality prong met (the condition in the definition that the contract satisfies), whether the deal requires consent according to the diligence findings, and a VDR (virtual data room) reference from the diligence inventory.

**Layout.** Disclosure schedules are usually a numbered list or a table, according to the skill, sometimes divided into sub-parts by contract type. Claude is told to match the other schedules in the draft agreement. The skill's template begins like this:

```markdown
## Schedule 3.[X] — Material Contracts

The following are the Material Contracts as of the date hereof:

### (a) Customer Contracts

1. [Agreement Title], dated [date], between [Target] and [Counterparty].
   [Brief description if the format calls for it.]
   [VDR: path]
```

Sub-parts (b) Supplier Contracts and (c) Real Property follow, with further sub-parts tracking the structure of the agreement's definition.